503 Service Unavailable is the response Anthropic's Compliance API gives to requests for local session transcript content when the organization's customer-managed encryption key cannot currently be used. Local sessions are those that run on users' machines. The failure is confined to the transcript content: session metadata continues to be listed during the same period.